A tax-form preparation app supports last year's rules in an older release and this year's rules in current development. Its agent guides changed between the two, and a developer patching the older release wants the agent to follow the guides as they stood then.

The `checkout` setting of the `github_repository` resource handles this in Claude Managed Agents. When a cloud-sandbox session mounts a repository, its root `.claude/skills` directory is scanned at session start from whatever state is checked out. The resource's `checkout` names a branch or a commit, and that state decides which skills load. With no `checkout`, the repository's default branch is used, which would hand the developer this year's guides.

Pointing `checkout` at the older release's branch or commit loads the matching skills. The scan runs only once, so switching to another state of the skills takes a new session.